`google_cloud_project` identifies the Google Cloud project in an Anthropic Terraform provider block for Claude Models on Google Cloud (Anthropic managed). It's one of three arguments that are all required on that platform. The other two are `platform`, set to `"google_cloud"`, and `workspace_id`, which carries the ID of the workspace to use. A complete block looks like this:

```hcl
provider "anthropic" {
  platform             = "google_cloud"
  google_cloud_project = "my-project-id"
  workspace_id         = "wrkspc_01AbCdEf23GhIj"
}
```